A training coordinator at an insurance brokerage is planning four separate lunch sessions: one each on giving Claude outside data and saved task routines in Excel, PowerPoint, Word, and Outlook. He assumes that every app has its own setup.

One session can cover the topic. Connectors, which bring in context from external tools, and Skills, which are reusable task recipes, work the same way across Claude for Excel, Claude for PowerPoint, Claude for Word, and Claude for Outlook. For staff who sign in directly with their Claude account, both are enabled in their Claude settings.

He should check how the company connects first. On a third-party platform such as Amazon Bedrock, Google Cloud Vertex AI, Microsoft Foundry, or an LLM gateway, connectors are the MCP servers an admin configures, and Skills from Claude settings aren't available.